`x-deny-reason: host_not_allowed` is a response header that, on an `HTTP 403` in a Claude Code cloud session or cloud scheduled task, confirms that the requested host isn't on the cloud environment's allowlist. Its absence proves nothing, because some blocked requests return a `403` without the header. A blocked host can also show up as a DNS error such as `ENOTFOUND`. In either case, compare the host with the environment's allowlist to confirm the block.